**Arguments and response of the Python webhook `create` call**

`client.beta.organization.webhooks.create` in the Anthropic Python SDK registers an organization webhook endpoint, a URL for events about your organization (Claude API, beta). It takes the `url`, an optional `name`, and the event types in `enabled_events`:

```python
client = anthropic.Anthropic()

endpoint = client.beta.organization.webhooks.create(
    url="https://example.com/anthropic-webhooks",
    name="Key alerts",
    enabled_events=["external_key.failed", "external_key.recovered"],
)

print(endpoint.id)
```

What comes back is the new endpoint with its fields, `id` among them, plus `signing_secret`. Only create and replace-secret responses include that secret, so store it securely.